Does a request have to ask before Claude reasons about a problem? In the Messages API the default answer is no, because thinking starts out enabled. The exception is a model whose default is off: there, reasoning happens only after the request switches it on. The switch is the `thinking` field, and the values it takes vary from model to model. In the Python SDK it is an argument to `client.messages.create`, written like this example of the adaptive type:

```python
thinking={"type": "adaptive"}
```